**What else a ZDR organization loses without a stored GitHub connection**

Anthropic can't store the GitHub connection of an organization that has zero data retention (ZDR) enabled for Claude Code. Two consequences follow from that single limit. The Claude GitHub App can't be linked to the Claude organization, and a feature of Claude Code analytics is unavailable too, namely contribution metrics.